Because a Zoom webhook should be treated as delivered at least once, a receiver has to be ready for repeats. Deduplication comes before any side effects, using the event ID, timestamp or resource key, and handlers must stay safe to re-run. This advice is step 8, the Retry and Idempotency Guardrail, in the Zoom plugin's Webhooks 5-Minute Preflight Runbook within Anthropic's knowledge-work-plugins repository.